**An unfamiliar name in a Claude Code manifest error**

A manifest error printed in the shell may name a plugin you don't recognize, because the name in the corrupt or invalid manifest line can be a temporary directory instead of the plugin. The real name sits in the prefix `Failed to install plugin "<name>@<marketplace>":`. That prefix, together with exit code 1, is how Claude Code's `claude plugin install` command reports a `.claude-plugin/plugin.json` that isn't valid JSON or that fails the schema.